**Claude Code routines vs. Claude Tag routines**

*I've used routines in Claude Code. Are the routines in Claude Tag the same feature surfaced in Slack?*

They're separate features, and the Claude Code one has been renamed. What Claude Code formerly called routines is now called cloud scheduled tasks. Those run under an individual user's account. A Claude Tag routine is a scheduled or run-once task that Claude runs on its own in Slack, and it runs under the agent identity. The agent identity is the set of service accounts Claude acts with: the Claude app in Slack, the Claude GitHub App on code, and the credentials an admin provisions for other tools.